Tomás, a data engineer, keeps several Claude Code sessions open across a long week and often wonders which one he neglected longest and what each said most recently. The rows of agent view answer both questions. Agent view is the session list in the Claude Code CLI, released as a research preview on May 11, 2026, and each of its rows carries three pieces of information: the session itself, its last response, and when the user last touched it. Scanning down the list, Tomás can read each session's latest reply and see how long it has been since he interacted with it. He reaches this list by running `claude agents`.